Amara runs a Node service that launches Claude Code at boot. She wrapped the launch in her own timer so that a stuck start wouldn't hang the deploy.

That wrapper isn't needed. In the TypeScript Agent SDK, `startup()`, which readies the Claude Code subprocess before a prompt exists, has a time limit built in:

```typescript
function startup(params?: {
  options?: Options;
  initializeTimeoutMs?: number;
}): Promise<WarmQuery>;
```

`options` is the same object that `query()` takes. `initializeTimeoutMs` is the longest wait for subprocess initialization, in milliseconds, with a default of `60000`. If initialization isn't finished in time, the promise rejects with a timeout error, which Amara can catch.

One detail matters if she uses slow SessionStart or Setup command hooks: on v0.3.304 or later, they get extra time only when `initializeTimeoutMs` is left unset.